**Q: At start, the self-hosted Agent Proxy prints "secret config: entry 2 of 5 (ids sorted)". The second entry in my secrets file looks fine to me. What am I misreading?**

You may be counting from the top of the file, but the number counts entries in id order. The start error has the form `secret config: entry <n> of <m> (ids sorted)`, so "entry 2 of 5" means the second of five entries once their ids are sorted, wherever it sits in the file. List the ids in the secrets file of your Claude Code Agent Proxy, sort them, and find the second one. Fix that entry, then restart the proxy.